A genealogy service runs an agent that traces family lines through old records. The owner charges a flat fee and cannot let one search cost more than a few dollars. Some runs also wander through distant cousins without ever writing the final report.

Claude Platform has a separate budget feature for each problem. A session budget is a hard spending limit in US dollars on one session, measured at public list prices, which answers the flat-fee worry. In Managed Agents the budget's amount is given in cents, so "500" means $5.

A task budget addresses the unfinished reports. It tells Claude how many tokens it has for a full agentic loop, so Claude can plan its work and finish before the budget runs out. The session budget caps dollars spent, while the task budget gives Claude a token figure to plan around.